On call one night, Viktor finds that a colleague's meeting listener has been hanging for an hour with nothing in its logs. He wants it to give up eventually and hint at what went wrong.

`waitForRTMSWebhook(meetingUuid)`, from the RTMS (Real-Time Media Streams) bot example in the partner-built Zoom plugin for Claude, does this. It returns a Promise that resolves when the `meeting.rtms_started` webhook arrives and rejects once `webhook_wait_timeout_ms` (default 300000, 5 minutes) has passed. The rejection error names three possible causes: the meeting hasn't started, RTMS isn't enabled for this meeting, or the webhook endpoint is unreachable.

```javascript
try {
    const rtmsInfo = await waitForRTMSWebhook(MEETING_UUID);
    await connectToRTMS(rtmsInfo);
} catch (error) {
    console.error('[RTMS] ABORT:', error.message);
}
```

The caller aborts on timeout because RTMS has no polling alternative.